**From $82 to $64.40: one job on two Claude Mythos versions**

Consider a job with 3 million input tokens, 1 million output tokens and another 2 million tokens read from the prompt cache. At the Claude Mythos 5 rates ($10, $50 and $1 USD per million), it comes to $30 + $50 + $2 = $82. At $8, $40 and $0.20 USD per million, the same token counts come to $24 + $40 + $0.40 = $64.40. Those lower rates belong to Claude Mythos 5.2 (`claude-mythos-5-2`), which only organizations verified by Anthropic can use.